**Our registered Cloud Storage bucket still shows `pending_configuration` after the Terraform run. What do we send to move it forward?**

Send the activate request. In Enterprise Frontier Safeguards (beta), customer-owned storage keeps a workspace's Sealed Safety Data in your own Google Cloud Storage bucket, and an External Storage is Anthropic's record of that bucket. Activating the record asks Anthropic to check your setup. The Admin API request has no body, so the Python SDK call takes only the External Storage ID:

```python
import anthropic

client = anthropic.Anthropic()

storage = client.beta.organization.external_storage.activate(
    "estrg_01SDCCSbTxrXDpWc1phhtcfK"
)

print(f"status: {storage.status.type}")
```

When every check passes, `status.type` becomes `available`. Leave 10 minutes between `terraform apply` and this call so that the grants have time to take effect.